**Running custom logic when an email event happens**

Some email handling should start from an event: a message arrives, a condition is checked, and code runs if the condition holds. The email-agent demo in Anthropic's claude-agent-sdk-demos repository covers this pattern with event-driven TypeScript scripts that watch for particular events, incoming mail being one example, and carry out their custom logic once the conditions are satisfied. The demo calls these scripts listeners.